Artemis is a cybersecurity startup based in North America. It builds an AI-native protection platform that gives enterprise security teams real-time detection and automated response. Anthropic's customer case study lists Artemis as a Claude Platform customer with AWS as its partner. Claude plays two roles at the company: it supplies the core reasoning that powers the platform's security agents, and it is part of the engineering workflows that build and maintain those agents.